**Sixty modifying requests a minute, shared across the Plugins API**

Each Claude Enterprise organization gets 60 requests per minute for everything in the Plugins API that creates, changes, or deletes something. The count is per organization, and these request types draw on one common allowance. If an organization has made 45 other modifying Plugins API requests within a minute, 15 remain for installation-setting writes, since Set Plugin Installation Setting falls under that same shared rate limit.